To tell the Claude API which Managed Agents session to report on when listing resources, a caller writes that session's ID into the URL path. In the curl example URL `https://api.anthropic.com/v1/sessions/$SESSION_ID/resources`, the shell variable `$SESSION_ID` holds this value. The string it supplies is the `session_id` path parameter, and the beta List Session Resources endpoint defines no other path parameter.